`actor_sub`, the single sign-on claim that names a session's creator in self-hosted Claude Managed Agents, is not present in every agent identity token. Tokens that can lack it include the one for a tool listing, the one for a subagent's call, and all tokens of a session created by the server API key. Where an access rule depends on the caller, the receiving MCP server or gateway should refuse a tool call without `actor_sub`.